`text` is an optional string field in the request body of the experimental Claude Code routine fire endpoint, which starts a saved routine over HTTP. It supplies initial context for the run, for example an alert body, a failing log line, or a git diff, and is passed to the routine alongside its saved prompt. The maximum length is 65,536 characters. The body as a whole is optional, and unknown fields in it are ignored.

```json
{"text": "Sentry alert SEN-4521 fired in prod. Stack trace attached."}
```